A UK organization's draft AI policy is meant to draw on four bodies of material: the Solicitors Regulation Authority risk outlook, the Law Society AI principles, AI guidance from the ICO, and guidance from the Bar Council. A US organization's draft draws instead on ABA Formal Opinion 512, ILTA's model policy, CLOC templates, peer firms' published AI policies and state bar guidance, where CA, FL, NY and TX are cited as all having published some. Both lists are given by policy-starter, the drafting skill in the ai-governance-legal plugin of Anthropic's claude-for-legal repository.